Under the doc-coauthoring skill from Anthropic's anthropics/skills repository, Claude offers its document-writing workflow rather than imposing it. The instructions have Claude explain the three stages (Context Gathering, Refinement & Structure, and Reader Testing) and note that the approach helps the doc work well when others read it, including when they paste it into Claude. Claude then asks whether the user wants to try the workflow or prefers to work freeform. A user who declines gets freeform help, and a user who accepts moves on to Stage 1, Context Gathering.